Holding a freshly minted `sk-ant-oat01-...` token from Workload Identity Federation does not mean every Claude API endpoint will accept it. A 403 on an API request, after an exchange that worked, shows that the token's scope does not cover the endpoint being called. The scope is granted by the federation rule that matched, so the field to review is that rule's `oauth_scope`.